New employees at Anthropic sometimes have questions they might be reluctant to bring to a colleague, such as the meaning of an acronym or the way to obtain an employee verification letter. During onboarding they can put these to an in-house assistant linked to every company documentation source by Model Context Protocol (MCP) integrations. Anthropic developed this internal knowledge assistant and named it Ask Claude.